The operations lead at a logistics company wants to learn how employees share their Claude chats. His first idea was a survey asking everyone to report what they had shared, but half the staff never answered.

Because the company is on the Claude Enterprise plan, there is a more direct route. Enterprise admins can export audit logs, and those logs include chat sharing activity. The operations lead can ask an admin to run the export and work from that record instead of self-reported answers.

The export belongs to admins on Enterprise plans. An individual employee who only wants to check their own sharing can open Settings > Privacy and look under Shared chats, which lists each shared chat with its date and who has access.